A ticketing company's engineer set up keyless access from CI to Claude Platform and tested it against the Default Workspace. Pointed at the production workspace, the same setup can't obtain a token.

The setup is workload identity federation, where a federation rule targets a service account and names a workspace. Token exchange needs that service account to be in the rule's workspace. A service account is already in the Default Workspace, which is why the test needed no extra step. For any other workspace, the Admin API adds it; in the Python SDK (releases from August 26, 2026 on):

```python
client.beta.organization.service_accounts.workspaces.add(
    sa.id, workspace_id="wrkspc_...", workspace_role="workspace_developer"
)
```

Here `sa` is the service account, and `workspace_id` is the same ID given to the rule. His setup script should skip this call when the rule uses the Default Workspace. Service account endpoints require an `org:admin` OAuth token in `ANTHROPIC_AUTH_TOKEN` and reject API keys.